Working at her terminal, a mobile team lead wants the bugs found in pull request 1234 to land in its discussion thread, where the author will see them. She would also like one last look before anything starts.

Claude Code's ultrareview, a research preview feature that runs a multi-agent code review in the cloud, offers this in its launch dialog, the confirmation shown before a review begins in an interactive session. She selects **Run and post the findings to the PR as me**. Adding `--post` to the command preselects that choice:

```text
/code-review ultra 1234 --post
```

The flag doesn't skip the dialog, and Claude Code still asks before launching. Posting needs Claude Code v2.1.227 or later and a pull request on `github.com`. She should keep the session open until the review finishes, because a session that ends earlier posts nothing.